To put the Sentry triage Managed Agents quickstart on a cron schedule, a deployment is made with `deployments.create`, and an existing deployment is re-pinned with `update`; both calls are in `deploy.py`. Starting a triage by hand, watching the session stream and downloading the resulting report is what `run_now.py` is for. Past runs and their failures can be reviewed with a third script, `runs.py`.